**Can an MCP server ask the user for extra information, and what's that message called?**

It can, and the Model Context Protocol (MCP) calls this elicitation. In the 2026-07-28 schema, `ElicitRequest` is a request from the server to elicit additional information from the user via the client.

```ts
interface ElicitRequest {
  method: "elicitation/create";
  params: ElicitRequestParams;
}
```

The `method` is always `"elicitation/create"`. The `params` field is of type `ElicitRequestParams`, a union of two shapes: `ElicitRequestFormParams` or `ElicitRequestURLParams`. The form variant is for requesting non-sensitive information through a form in the client. After the user responds, the client returns an `ElicitResult` to the server.